**True or false: four beliefs about vaults in Claude Managed Agents**

A vault is where Anthropic stores credentials for Managed Agents sessions. The sandbox is the container in which an agent's code runs.

**"Once a credential is in a vault, my session is set up to use it."** False. You reference the vault when creating the session, with `vault_ids: ["vlt_..."]`. From then on Anthropic handles run-time substitution of secrets and refreshes OAuth tokens before they lapse.

**"Every vaulted OAuth token gets renewed."** False. Auto-refresh depends on the `refresh` block of an `mcp_oauth` credential. If all you have is an access token that cannot be refreshed, create the credential and leave that block out entirely. It is a legitimate configuration with a time limit: the agent reaches the MCP server until the token expires and loses access afterwards.

**"A prompt-injected agent has no possible way to see a vaulted secret."** Nearly true, with one exception. Vaulted credentials are deliberately kept out of the sandbox, so code there, including code the agent wrote under injected instructions, has nothing to read. The exception is a service that returns the secret. Nothing redacts responses on their way in, so an endpoint that repeats request headers back would reveal the value. Restrict allowed hosts to ones you trust.

**"Any secret string can be vaulted and used."** False. Substitution never happens in a URL path. A Slack incoming-webhook URL carries its secret exactly there, which rules it out. The fix for such endpoints is header-based authentication. For Slack, place a bot token in `Authorization` and send messages through `chat.postMessage`.